One repository, Claude Code installed, and a single engineer with good knowledge of the codebase: a team with these has everything required to give Claude a standing description of its project. No earlier practice has to be adopted first, since the prerequisites are listed as none. What the team sets up is CLAUDE.md, the context file Claude reads at the start of each session.